**Safe to build a product on an Experimental MCP extension?**

Only if you can absorb sudden breakage. SEP-3392 (created 2026-09-25) gives implementers of an Experimental Model Context Protocol extension no promise at all: the design may change, or it may disappear. Any change is allowed, at any time and without notice, and the only approval needed comes from an Extension Maintainer, a maintainer listed in the repository's `MAINTAINERS.md`.

You can recognize this stage by location. The specification sits at `specification/experimental/<name>` inside an `ext-<area>` repository, or the extension lives in its own `experimental-ext-<name>` repository. Beta is the first stage where real usage is welcome.